# Four misconceptions about tool search on the Claude Messages API

Tool search lets Claude find tools in a catalog of deferred definitions (those marked `defer_loading: true`) and load them when needed. Four beliefs about it are wrong.

**"It improves any request that has tools."** Some applications do better with standard tool calling. That is the case when there are fewer than 10 tools, when all tools get used in each request, or when the definitions add up to less than 100 tokens.

**"Anthropic keeps my catalog on file to search later."** The tool is server-side and run by Anthropic, but it stores nothing after the response. Each call searches, in memory, the definitions sent in that request.

**"Zero data retention eligibility implies HIPAA eligibility."** These are separate statuses. On `/v1/messages`, the tool search tool is eligible for zero data retention, subject to restrictions for Covered Models, and it is not HIPAA eligible.

**"A streaming client can't see the search."** The search is visible as it happens. The stream opens a `server_tool_use` block:

```sse
event: content_block_start
data: {"type": "content_block_start", "index": 1, "content_block": {"type": "server_tool_use", "id": "srvtoolu_xyz789", "name": "tool_search_tool_regex"}}
```

Next come `content_block_delta` events whose `input_json_delta` payload spells out the search input, for instance `{"pattern":"weather"}`. The stream goes quiet while the search executes. A second `content_block_start` then brings a `tool_search_tool_result` block containing a `tool_search_tool_search_result`, with the discovered tools listed in `tool_references`, and Claude proceeds with those tools.